A front-end developer is prototyping a site generator with an agent built on the Claude Agent SDK in Python. Each session she approves dozens of small requests to edit a file, create a folder, or move a stylesheet, and the clicking slows her down more than the coding does.

The `acceptEdits` permission mode fits this kind of work. File edits and filesystem operations such as `mkdir`, `rm`, and `mv` are approved automatically when they fall inside her working directories.

```python
from claude_agent_sdk import ClaudeAgentOptions

options = ClaudeAgentOptions(permission_mode="acceptEdits")
```

The approval has limits. Bash commands that aren't filesystem operations still need normal permission. Claude Code also doesn't auto-approve work on a path outside those directories, writes to a protected path, or an `rm` or `rmdir` of a path it recognizes as critical. She can add another directory with `add_dirs`.